**What keeps running while one call awaits your answer**

The agent can go on working, its other scripts can proceed, and sibling calls in the same script can continue, even though one call is waiting for you to allow it. The server may delay some call, but the pending question stops none of this activity. This is how approvals behave with async tools, the Claude Managed Agents feature (beta, header `managed-agents-2026-04-01`) in which scripts make the agent's tool calls: each approval covers a single call. If the tool is a custom one, your own client is where the call is held until you permit it.